**Copying the quoting example into an app with a `lookup_docs` tool**

An application on Claude Fable 5.1 retrieves material through a tool called `lookup_docs`, and its developer adopts Anthropic's example for quoting retrieved sources. The comparison of two newspapers can stay as written, paraphrased throughout except for the marked phrase "entirely foreseeable." The two opening lines need the real tool's name, which signals templated tool output and not words for the model to print:

```text
[lookup_docs: Harbor Bridge closure Riverton Ledger]
[lookup_docs: Harbor Bridge closure Coast Dispatch]
```

These take the place of the original `[web_search: ...]` lines.